A Claude in Chrome local session, once captured, is unaffected when the user deletes the conversation or the scheduled shortcut (a saved prompt that runs on a schedule) that started it. Remote sessions and chats differ: after a user deletes one, the Compliance API stops returning its message content. Retention can also remove conversations before they are exported, so a Claude Enterprise organization should run its export on a regular schedule.